Safety Notices are how Anthropic sends messages about Safety Cases, its requests to investigate messages, in Enterprise Frontier Safeguards (beta). A notice can concern one case, several cases, or your organization as a whole. When Anthropic writes a notice as a file, it goes to `review-notices/<id>.json` in the Case bucket, a path given for Amazon S3, and Anthropic never changes it afterward. Files cover only some notices. The Safety Cases API lists every Safety Notice, including those that were never written to the bucket.